**Matching streamed deltas to their content blocks**

While a Claude API response streams in, content arrives as a series of changes called deltas, and the client has to know which content block each change belongs to. Position in the stream is not one delta per block, since multiple deltas in a row may target the same one. According to the evaluation set in Anthropic's Claude Cookbook guide on retrieval augmented generation (July 2, 2024, Claude 3-era models), the value that identifies the target block is the `index` field.